**Progressive disclosure in Agent Skills: the first level**

Progressive disclosure is the way Agent Skills in the Claude API reveal their content to Claude in levels. The first level is discovery through metadata, meaning a Skill's name and description. Claude loads that metadata at startup and uses it to determine which Skills are available, while the full instructions remain unloaded. The Skills API list call returns this metadata for each Skill. In the Python SDK, the call for Anthropic-managed Skills is:

```python
skills = client.skills.list(source="anthropic")
```